**`/teleport` and `/remote-env`**

`/teleport` and `/remote-env` are slash commands that were added in Claude Code 2.1.0, released on January 7, 2026. Together they allowed users to resume and configure remote sessions. Both commands were introduced for claude.ai subscribers, which is the audience the addition was tied to in that release.

```
/teleport
/remote-env
```